**Where do I get the widest choice of models for summarizing a conversation in the background?**

The Claude API. Background compaction, which requests a summary while the conversation continues on its full history, is in beta there through the Messages API on 18 models, more than any other platform lists:

- **Fable:** Claude Fable 5.2, 5.1 and 5
- **Mythos:** Claude Mythos 5.2, 5.1, 5 and Claude Mythos Preview
- **Opus:** Claude Opus 5.6, 5.5, 5, 4.8, 4.7 and 4.6
- **Sonnet:** Claude Sonnet 5.6, 5.5, 5 and 4.6
- **Haiku:** Claude Haiku 5.5

Requests need the `compact-2026-09-04` beta header. Cloud platforms publish their own, shorter lists, so check yours before assuming one of these models carries over.